A security engineer at a games studio worries about sandboxes that get reused. Someone could have approved an extra network rule by hand last night, and she wants to know whether the next job inherits it.

The openshell-policy reference in anthropics/claude-quickstarts handles this in its dispatcher hook, `dispatcher/hook.sh`. Every kind of agent has a signed ceiling, the most network access its Claude Managed Agents sessions may ever hold. The hook writes a new NVIDIA OpenShell sandbox's starting policy only once `agentpolicy prepare` has proved it inside that ceiling.

A second proof covers what the OpenShell gateway actually reports. The hook runs `agentpolicy verify-sandbox` right after the sandbox is made and again each time it is reused or restarted. A reused sandbox that no longer fits is replaced. A hand-approved rule stays live until the session's next work item, when that proof runs.